Every new customer of a survey-building product currently has to find its homepage first. The founder would like a second route, one that starts where people are already chatting with Claude.

Signing in with Claude, in beta on Claude Platform, opens that route. When the product offers Claude as a sign-in option and has a connector with a Verified listing, people sign up for the service from inside Claude as they add the connector. A Claude user becomes a user of the survey product during that step. The founder needs a Verified listing, a registered OAuth app, and a request to Anthropic to turn on the **Continue with Claude** dialog box, which stays off for a listing until then. The reach has limits: some people never see the dialog box, such as members of Claude Enterprise organizations and people on the Claude mobile apps.